**Admin defaults for Claude Whiteboards, Claude Sheets, and Claude Data**

Claude Whiteboards, Claude Sheets, and Claude Data have different defaults depending on the plan. On Team plans, all three are on by default. On Enterprise plans, Whiteboards and Sheets are off by default, and Anthropic's November 10, 2026 announcement said Claude Data would turn on by default on November 20, 2026. Admins can change these settings anytime in Organization settings > Artifacts.